Before trusting its cloud identity provider, a veterinary telehealth startup planned to copy the provider's signing keys into a config file by hand. Then an engineer noticed that the provider answers at `/.well-known/openid-configuration` under its issuer URL.

That address makes the copying unnecessary. In Workload Identity Federation (WIF) on Claude Platform, a federation issuer (ID prefix `fdis_`) registers an OIDC identity provider with the organization. Its `jwks` field tells Anthropic how to obtain the provider's signing keys. The field is a discriminated union, meaning the `type` key selects which shape applies. For a provider that serves `/.well-known/openid-configuration` at the issuer URL, the right value is `{"type": "discovery"}`.

With the Python SDK and an `org:admin` OAuth token (Admin API keys are not accepted):

```python
import anthropic

client = anthropic.Anthropic()

issuer = client.organization.federation.issuers.create(
    name="clinic-idp",
    issuer_url="https://idp.example.com",
    jwks={"type": "discovery"},
)
```